**Review comments on a Python browser agent**

The pull request adds `MyBrowser`, a driver for Claude's browser use tool. It subclasses `BetaAbstractBrowserToolset20260801` (beta, Python SDK), implements `navigate`, `screenshot`, `left_click`, and the state report, and delegates the work to `backend`, the team's Playwright wrapper. That structure is correct. Three changes are requested.

**1. Pass a URL policy.** Without one, the SDK checks no URL. A policy takes a `BetaURLContext` and the URL, raises `ToolError` to block, and returns nothing to allow. This starting point is an example, not a production policy:

```python
ALLOWED_HOSTS = ("example.com", "iana.org")
SCHEME_PREFIX = re.compile(r"[a-z][a-z0-9+.-]*:", re.IGNORECASE)

def is_allowed(url: str) -> bool:
    if url.lower() == "about:blank":
        return True
    with_scheme = url if SCHEME_PREFIX.match(url) else f"https://{url}"
    try:
        parts = urlsplit(with_scheme.replace("\\", "/"))
    except ValueError:
        return False
    host = parts.hostname or ""
    listed = any(host == name or host.endswith(f".{name}") for name in ALLOWED_HOSTS)
    return parts.scheme in ("http", "https") and listed

def url_policy(context: BetaURLContext, url: str) -> None:
    if not is_allowed(url):
        raise ToolError(f"blocked: {url} is not on an allowed host")
```

Keep the backslash replacement, because a browser reads `\` as `/` in a web URL. Keep the scheme test too, because the SDK doesn't check schemes.

**2. Reorder `close`.** The draft shuts the backend first. The parent's `close` goes first, so no call is still using the browser:

```python
def close(self) -> None:
    super().close()
    if not self.backend.closed:
        self.backend.close()
```

**3. Enable early start.** With `run_tools_eagerly=True`, a call can start before the response ends:

```python
with MyBrowser(backend, url_policy=url_policy) as browser:
    runner = client.beta.messages.tool_runner(
        model="claude-opus-5-6",
        max_tokens=1024,
        tools=[browser],
        messages=[{"role": "user", "content": "Open iana.org"}],
        stream=True,
        run_tools_eagerly=True,
    )
    for stream in runner:
        print(stream.get_final_message())
```